When an external key belongs to one of your customers, the Anthropic Terraform provider lets you tie it to the user profile that represents that customer. The tie is permanent, since it cannot be altered afterward, and it restricts attachment: only a Workspace with that same user profile can use the key. You create the binding by passing the profile's ID to the `user_profile_id` argument of `anthropic_external_key`.

```terraform
resource "anthropic_external_key" "example_external_key" {
  user_profile_id = "<user_profile_id>"
  provider_config = {
    aws = {
      kms_arn = "arn:aws:kms:us-east-1:111122223333:key/abcd1234-5678-90ab-cdef-000011112222"
    }
  }
}
```